Lucía studies bioinformatics and uses a tool server that loads a large gene index before it is ready. On her laptop the load is slow, and Claude Code reports that the server timed out while starting. She has been relaunching and hoping for a faster start.

The server connects through the Model Context Protocol (MCP), the open standard Claude Code uses for external tools. When an MCP server times out while starting, the fix is to raise the `MCP_TIMEOUT` environment variable. Lucía can set it on the command that launches Claude Code:

```
MCP_TIMEOUT=120000 claude
```

The value is in milliseconds, so `120000` means two minutes. The unit is easy to get wrong: a value of `120` would mean 120 milliseconds rather than 120 seconds.